**The continue-connecting question from `ssh` when troubleshooting Claude Desktop**

The question from `ssh` about whether to continue connecting is one response you can get when you test, in a terminal, a host key that Claude Desktop refused. Along with the question, `ssh` shows a fingerprint. Compare it with the fingerprint of the machine that `ssh` names, which can be a jump host between your computer and the remote machine. Answer `yes` only when the two match. When they differ, or when you have no way to check, don't connect.